A makerspace running a tool-lending chatbot has one AWS account, and several members hold broad admin rights in it. The maintainer assumes that encryption keeps those members out of the bucket for Claude data.

The Enterprise Frontier Safeguards (EFS) S3 template creates a `SYMMETRIC_DEFAULT`, `ENCRYPT_DECRYPT` KMS key with rotation enabled. Its policy gives the account root `kms:*`, and lets `s3.amazonaws.com` call `kms:GenerateDataKey` for this account and bucket only, so that S3 Inventory can encrypt reports.

```yaml
EnableKeyRotation: true
KeySpec: SYMMETRIC_DEFAULT
KeyUsage: ENCRYPT_DECRYPT
```

The key does not shut out the account's own administrators. Anyone there who can create IAM roles, or has wide S3 and KMS rights, can read transcripts, review files and file metadata, delete files and cut off Anthropic's access. The maintainer should weigh that before sharing the account.